**Finding the prompt and the reply in a flagged message**

To see what was sent to Claude and what came back, an investigator working a Safety Case needs the exchange that Anthropic stored. A message read in the beta Safety Cases API supplies both halves, as `request` and `response`, inside an object whose `type` is, for example, `create_message`. Code that parses it should handle a missing reply, since a `null` value in `response` means that none was stored. The object lives at `details.content` in the read result.